Before an older version of self-hosted Claude Managed Agents is started in a rollback, some changes have to be made a second time. If you switched to a new signing key for workload authorization grants (beta), or took access away, going back can reverse that work. The reversal comes from the old release's files, so those files are where the operator redoes each change.